# Pre-launch checklist: token spend in a document-processing agent on the Claude API

This checklist follows a request from intake to final answer, for an agent that accepts user uploads and works through them over several turns.

**At intake**
- Unbounded user-supplied input passes through token counting, which serves as an ingestion gate.
- Images are downscaled to what the task needs.
- Tables and PDFs go through the Files API plus code execution. Drop the sandbox where there is nothing to extract or compute, since it then only adds tokens.

**In the prompt prefix**
- Automatic prompt caching is on for the repeated system prompt and tools.
- The static prefix carries an explicit `cache_control: {"type": "ephemeral"}` breakpoint if many independent conversations share it or its layers change at different rates.
- The 1-hour TTL, a longer cache lifetime, is used if calls arrive more than five minutes apart.
- Dynamic content lives in the newest user turn and never above the breakpoint.

**During the loop**
- Bulky results that pile up over a long loop are handled by server-side context editing or compaction. Neither is enabled when loops are short or the cleared content is still needed.
- The cost estimate accounts for each edit breaking the cache from that point onward.
- Client-side pruning happens at natural boundaries, and only on models that don't run the preserved thinking check. On models that run it, editing earlier turns from the client also invalidates later thinking.

**At the response**
- The prompt shows the desired output shape with an example.
- `max_tokens` is set as a backstop.
- A stop-sequence sentinel, a marker string that ends generation, covers early exits.